SCIM provisioning creates Claude Enterprise users from identity provider (IdP) groups. The identity team maps IdP groups to the Enterprise organization and enables group mappings so seats are assigned automatically. Enough seats must be purchased before syncing, since users without an available seat become "Unassigned." The team confirms Claude Code is enabled for the organization and, if features are scoped with custom roles or groups, granted to developer groups. It then opens Organization settings → Organization and access, clicks "Sync" under Directory sync (SCIM), and checks there that users received the correct seat type.